When someone changes or archives a resource in the Console, provisioning the copilot-kit-ag-ui quickstart (the Claude Managed Agents × CopilotKit finance assistant) can stop short. Claude Code is instructed by the project's `CLAUDE.md` not to go straight to `--force` in that case, and to put the reason in front of the user first. The situation is recognized by the words `refusing to apply` in the output of `ant apply`.